Worried about outages during a weekend sale, the developer of a thrift-store listing assistant adds a list of backup models to each Claude Haiku 5.5 request. The Claude API rejects it with a 400.

Claude Haiku 5.5 has no server-side fallback, so a `fallbacks` list is invalid on this model and has to be removed from the request.

Two other Claude Haiku 5.5 rejections could affect the same assistant. If thinking is off, changing effort on a per-message basis returns a 400, so effort should stay constant while thinking is disabled. And if the assistant operates the shop's desktop inventory program, a `tools` entry of type `computer_20250124` returns a 400 on the Claude API and Google Cloud. The replacement entry is:

```json
{"tools": [{"type": "computer_toolset_20260801"}]}
```